**A missing `response.model_output` attribute on request spans**

Request spans from Claude Code's detailed beta tracing can arrive without `response.model_output` after an update to 2.1.354 or later. The release of December 21, 2026 tied the omission of that attribute to one environment variable setting: `OTEL_LOG_ASSISTANT_RESPONSES=0`. Anyone who wants the attribute back can remove the variable or give it the value `1`; either one works.

```bash
unset OTEL_LOG_ASSISTANT_RESPONSES
```